**I've got my logo as a base64 data URL. I can hand that straight to the Zoom Layers API's `drawImage()`, right?**

No. According to the Layers API reference in the Zoom plugin from Anthropic's knowledge-work-plugins repository, `imageData` has to be a standard JavaScript `ImageData` object, which carries width, height and pixel bytes. A base64 data URL is the wrong type. You get an `ImageData` object by drawing on a canvas and reading the pixels back with `getImageData()`:

```javascript
const canvas = document.createElement('canvas');
canvas.width = 1280;
canvas.height = 720;
const ctx = canvas.getContext('2d');
// ... draw on canvas ...
const imageData = ctx.getImageData(0, 0, canvas.width, canvas.height);

const { imageId } = await zoomSdk.drawImage({
  imageData,
  x: 0, y: 0,
  zIndex: 0
});
```